**Run-time values that auto mode's review can't see**

In Claude Code's experimental Code Mode, Claude might write code that picks a file from search results and then edits it:

```javascript
const files = await $`rg -l "function retryPolicy" src`.text();
const target = files.trim().split("\n")[0];
await edit(target, "maxAttempts: 3", "maxAttempts: 5");
```

The value of `target` exists only once the code runs. Auto mode's classifier never sees it, because its review covers the piece of code beforehand rather than each tool call. Calls that need firm control therefore need rules or hooks. Some prompts still appear in auto mode, including for calls in code you approved yourself following repeated classifier blocks.